The deletion procedure for a user profile with a linked workspace, used by a platform on Claude Platform when an Enterprise Frontier Safeguards (EFS) customer leaves, has five steps in a set order:

1. Stop requests and close Safety Cases.
2. Save or delete files and results.
3. Archive each linked workspace.
4. Wait 3 hours if a bucket was attached.
5. Send the delete request.

Archiving can't be undone, so the first two steps are finished before the third.